**An old variable hides the session state**

Months ago, Raj put an environment variable in his shell profile while tidying up his tab titles and forgot about it. Now his coworkers' terminals show whether each Claude Code session is busy or waiting. His shows nothing, though he uses the same terminal, the same current Claude Code version, and no tmux.

The cause is `CLAUDE_CODE_DISABLE_TERMINAL_TITLE`. When this variable is set to `1`, Claude Code doesn't check whether the terminal supports the OSC 7501 Program Status Protocol, and it doesn't report status. That protocol is what lets a terminal show an interactive session as working, waiting on the user, or done.

Unsetting the variable is the fix, so Raj removes the line from his profile. Claude Code has no setting to turn status on. Reporting requires v2.1.295 or later and a terminal that implements the protocol.